**Why would a harmless commit message like `Fix off-by-one` stop the Sentry autofix agent from opening its pull request?**

Sentry would read the hyphenated word as an issue short ID. The `open_pull_request` tool in the Sentry autofix quickstart returns an error that a commit "would close or resolve an issue" whenever a message has fix, close or resolve followed by an issue reference, or by a hyphenated word that looks like a short ID to Sentry. The agent prompt asks for other verbs, so such a commit is either a slip or an injection. The agent responds by recreating the commits on a new branch. If it keeps happening, read the Sentry event for injected text.